# Deep links into the Claude mobile apps

A URL scheme is the prefix before `://` that tells a phone's operating system which app should handle a link. The Claude apps for iOS and Android respond to the `claude://` scheme, so a third-party app, a shortcut, or a web page can send a person straight into the Code tab, the part of the app that holds Claude Code sessions. The links work only when the account has access to Claude Code. On an account without that access, they do not work.

Three routes cover the available destinations:

```
claude://code
claude://code/{session-id}
claude://code/new
```

The first, `claude://code`, opens the Code tab on the session list. The second replaces `{session-id}` with the ID of an existing Claude Code session and opens that session directly. When the app does not recognize the ID, the person lands on the session list instead, the same place the first route leads. The third, `claude://code/new`, opens the new-session composer, the screen where a session is set up. It can open with nothing filled in, or it can arrive prefilled through four parameters, `q`, `mode`, `repo`, and `branch`, none of which is required.

Each of these Code routes also has a web-address form, called a universal link, under `https://claude.ai/code/...`. What happens when someone taps one depends on the device. If the Claude app is installed, the operating system hands the link to the app. If it is not installed, the link opens in the browser.